**My plugin's name is unique, yet creating it fails with a 409 saying `skill_name_taken`. What's colliding?**

The clash involves a skill inside the plugin, not the plugin's own name. In the Plugins API for Claude Enterprise organizations, `POST /v1/organizations/plugins` returns `409` with `skill_name_taken` when two things are true: the plugin is headed for the library marketplace, and one of its skills has the same name as an organization skill. The library marketplace is the default destination when you leave out `marketplace_id`.

There are two fixes. Rename the skill in your plugin, or go to claude.ai and remove the organization skill that has that name.